Devi, a product designer at a logistics firm, keeps her team's buttons, forms and tables in a code repository, while a second set of components lives in design files. She is tired of generated mockups that ignore both.

Claude Design handles this through its design system import, which Anthropic rebuilt to give more flexibility and increase precision. A design system here is the set of components and standards a team builds with. Devi can bring in one or several design systems, and they can come from a GitHub repo, design files, or raw uploads, so both of her sets qualify.

After the import, Anthropic describes three steps inside Claude Design: Claude builds with the imported components, checks its output against the design system, and makes corrections before the user sees the result.